To record a meal from a Claude chat, a user can simply describe what they ate, and the foods and macros are identified by Levels, the service that holds their food logs. When the meal repeats an earlier one, the user can instead log that past meal again item for item. Both options are features of the Levels connector, which links Claude to a user's Levels data.